Priya is helping her manufacturing company set up Claude Enterprise. She wants to make the big rollout choices herself this week, and she is unsure what level of access she must ask for first.

She needs Owner-level access in the Claude Enterprise organization. The five rollout decisions taught in the Claude Academy course "Deploying Claude Enterprise with Confidence" are Structure & Identity, Access, Governance, Spend, and Visibility. All five are organization-wide settings, and they take Owner-level access. The course is a separate matter: Owner access helps a learner work along in their own organization, but it isn't required to finish. Priya can therefore start learning right away and record each decision and its owner in the course's work-along companion, while applying those settings takes Owner-level access.